Marta runs a small online ceramics shop and handles its search visibility herself. She wants help reading her Google search data, but she is wary of any tool that might alter settings while it looks around. A listing in the Claude marketplace on claude.com speaks to both concerns: the plugin Google Search Console – Automations.app. It provides 12 skills for working with Google Search Console, and the listing describes all of them as read-only. Their scope covers SEO reporting, click-drop diagnosis, CTR (click-through rate) opportunities, URL inspection, indexing and sitemaps. Marta can get it from the "Add to Claude" button on the plugin's marketplace page. Among the included skills, gsc-performance-baseline summarizes her numbers over comparable periods, and gsc-click-drop-diagnosis investigates a decline in clicks or impressions.